**Can I avoid the large CLAUDE.md notice by splitting the file up?**

*My plan is to break one big CLAUDE.md into several medium files and pull them in with @-imports. Claude Code only checks each file's size separately, doesn't it?*

That belief is out of date. Claude Code shows a notice at startup when CLAUDE.md is large, and version 2.1.281 (September 23, 2026) improved that notice to also count instruction files together. As a result, many mid-sized files and @-imports were caught as well.

On 2.1.281 or later, spreading the same instructions across several files can still trigger the startup notice, because the combined size counts. If you see the notice even though no single file looks big, consider the total across your instruction files and their @-imports.